`workflow_run_id` on a `workflow_run.error` event in Claude Managed Agents (beta) can be empty. The event reports either an error of a workflow run or a start that the server refused, and it includes `error` (`Error` in C# and Go). When no run was created, the ID is `null`. The SDKs express this as `None` in Python, `nil` in Ruby, `Optional.empty()` in Java and `""` in Go. The event applies to agents with dynamic workflows turned on.